**If I subscribe my endpoint to `session.status_terminated` today, will Claude Managed Agents send me the ones from last week?**

No, there is no backfill. In Claude Managed Agents webhooks (beta), each endpoint has a list of `data.type` values that it receives, and an event goes only to endpoints subscribed to its type at the moment the event is emitted. If no endpoint was subscribed to `session.status_terminated` last week, those events were never delivered, and adding the subscription now doesn't bring them back.

Subscribe to an event type before you need it, for example before starting the sessions whose termination you want to hear about. To learn the state of earlier sessions, list or fetch them through the API.